A civil engineering practice labels its Claude Enterprise projects with job codes. Its developer's sync script can set a label on a project, yet the step that first checks which labels a project already has doesn't work with the same credential.

The key holds only `write:project_tags`. On an Enterprise Admin API key, write and delete scopes do not cover read endpoints, so a script that both inspects and changes something needs the read scope too. Here the primary owner selects `read:project_tags` together with `write:project_tags`. The Admin API for project tags is in beta, and both scopes act on projects across the organization, private ones included.

Plugins follow the same pattern: `read:plugins` goes with `write:plugins`. There is exactly one exception. `write:ip_allowlist` both reads and replaces the IP allowlist (its endpoints are in beta), so it needs no companion read scope.